While cleaning up her Mac, mobile developer Hana ran `which -a claude` to hunt for duplicate copies of Claude Code. The output included an entry she didn't recognize, ending in `.local/share/claude/bin/claude`, and she nearly deleted it as a leftover from an older install.

That path isn't an extra installation. When listing `claude` binaries in PATH on macOS or Linux, a path ending in `.local/share/claude/bin/claude` is part of Claude Code's native install, which is the recommended one to keep. Windows has a counterpart: if `where.exe claude` in PowerShell prints a path ending in `.local\share\claude\bin\claude.exe`, that file also belongs to the native install.

Hana leaves the entry in place. The extras she should look for are other kinds of install, such as an npm global install, a legacy local npm install in `~/.claude/local/`, or a Homebrew cask.